Reading a Claude agent thread as a transcript means grouping its spans (recorded steps in a trace) by `gen_ai.conversation.id` and sorting them by start time. For a team on AWS, the platform matters here. Both Amazon Bedrock and Amazon Bedrock (bedrock-runtime) show OpenTelemetry, the vendor-neutral tracing standard, for the Messages API and nothing else. The AWS option with a Managed Agents entry, Available on all models, is Claude Platform on AWS.